The Risotto plugin, as described in its Claude marketplace listing, brings four kinds of activity directly into a user's AI workflow. Users can browse tickets, search their knowledge base, look up users, and run runbooks and automation tools. The listing presents all four as things done from within the AI workflow itself.